# Worked example: one `type` call through the TypeScript computer toolset

A developer runs the beta computer toolset (`computer_toolset_20260801`) from the Anthropic TypeScript SDK. `MyDesktop` is their subclass of `BetaAbstractComputerToolset20260801`, and `askUser` is their own prompt function.

```ts
import type { BetaComputerConfirmContext } from '@anthropic-ai/sdk/helpers/beta/toolsets';

async function confirm(ctx: BetaComputerConfirmContext): Promise<boolean> {
  const pressesKeys = 'text' in ctx.input && !!ctx.input.text;
  if (!['type', 'key', 'hold_key'].includes(ctx.member) && !pressesKeys) return true;
  const escape = (ch: string) => `\\u{${ch.codePointAt(0)!.toString(16)}}`;
  return askUser(`Allow ${ctx.member}?\n${JSON.stringify(ctx.input, null, 2).replace(/[^\n -~]/gu, escape)}`);
}

const desktop = new MyDesktop(backend, {
  confirm,
  toolConfigs: { cache_control: { type: 'ephemeral' } },
});
```

**Request.** Because of `toolConfigs`, the toolset's `tools[]` entry carries `cache_control` with type `ephemeral`.

**A screenshot.** The tool name in `ctx.member` is `screenshot` and the input has no `text`, so `confirm` returns `true` without involving anyone.

**A typing call.** Suppose the model copies a string from the screen and calls `type`, and the string is `report` followed by a zero-width space (U+200B). The member is on the keyboard list, so a person is asked. `JSON.stringify` alone would pass that non-ASCII character through untouched and the approver would see only `report`. The regular expression catches it, and the prompt shows `report\u{200b}`. Escaping matters since the model may be relaying screen content, and the text approved has to match the text that runs.

**Execution.** After approval, the call reaches `execute(ctx, name, input)`. A subclass may override this hook and call `super.execute(...)` to wrap every call in its own code, or omit `super` and forward calls to a remote desktop. Since the hook comes after `confirm`, a change made to `input` there is checked by nothing.